**Zoom Commerce: which scope to attach a PDF to a quote, and which to download it later?**

Uploading takes the write scope and downloading takes the read scope. According to the granular OAuth scopes reference in the Zoom plugin for Claude (anthropics/knowledge-work-plugins), the Zoom Commerce Platform group has three file endpoints covered by two scopes. Uploading an attachment PDF file in the context of a deal registration or quote uses `zoom_commerce:write:file:admin`. Downloading a file associated with a quote or deal registration uses `zoom_commerce:read:file:admin`, and that same read scope covers getting details of all files associated with a quote or deal registration.